**Am I right that Rising Academies skipped laptop-based edtech because hardly any of its students could use it?**

Yes, that is the reason the organization gives. By Rising Academies' account in Anthropic's case study, conventional edtech solutions that require laptops and reliable high-speed internet reach less than 5% of students in its service regions. It therefore developed tools that work on basic smartphones and WhatsApp, including the Claude-based Rori for students and Tari for teachers. Shabnam Aggarwal, Chief Technology Officer at Rising Academies, said the approach "meets families where they are," because it uses technology that is already integrated into their daily lives.